A Conditional Access policy may block the connection between a work or school account and Claude's Microsoft 365 connector. The signs are that Microsoft keeps asking the user to verify, or keeps sending the user back to sign in. A user who sees this behavior should raise it with the organization's Microsoft Entra admin.